**Our auth server does Dynamic Client Registration, so Claude can just register itself for auto-connect, can't it?**

Not for this feature. Enterprise Managed Auth, which Claude calls auto-connect and makes available on Team and Enterprise plans, doesn't support Dynamic Client Registration (DCR). Your connector's authorization server has to register Claude in one of two other ways:

- through a Client ID Metadata Document
- through a client that Anthropic set up for your server's URL

Have one of these in place before you add Enterprise Managed Auth, since it is a prerequisite. A client ID and secret that you entered in the developer portal won't fill the gap either, because Enterprise Managed Auth sign-ins don't use them.